**Claude Code exits when given a plugin directory**

A user who tries to load a plugin from a local folder with `claude --plugin-dir ./any-mod` may see Claude Code exit with a message beginning like this:

```text
--plugin-dir is disabled by your organization's managed settings (disableSideloadFlags)
```

The cause is a policy that the organization deployed through managed settings, which an administrator delivers as a file, through MDM, or from the claude.ai admin console. The key responsible is the one named in parentheses, set to `true`:

```json
{ "disableSideloadFlags": true }
```